**System prompts that ask for sparing advisor use**

"Reserve the advisor for genuine uncertainty" is the kind of system prompt line that tells an executor model to hold back on consulting its stronger advisor model through Claude Platform's advisor tool (beta header `advisor-tool-2026-03-01`). Adding a later user message that reminds the executor to call the advisor would give it a conflicting instruction. An application with restraint wording like this should therefore not send that reminder, called the mid-conversation nudge, at all.